**Beginner question! I keep running into "beta headers" while reading about the Claude API. What are they actually for?**

On Claude Platform, a beta header gives you access to experimental features and new model capabilities before they become part of the standard API.

Interleaved thinking, where Claude reasons between tool calls, offers a concrete case. Its beta header is `interleaved-thinking-2025-05-14`, and Messages API requests to Claude Opus 4.5 or Claude Haiku 4.5 need it, along with the deprecated extended thinking, to interleave. The requirement depends on the model in this case: on the Claude API, Claude Opus 4.6 and Claude Sonnet 4.6 have the same feature available without a beta.